"Private project" is the placeholder text used in the CSV file exported from the spend by project or tag page under Organization settings in claude.ai. It stands in for the name of any project that isn't open to the whole organization. This matters when the export is used to gather project IDs for the beta project tag endpoints, because those projects can't be recognized by name in the file.